To give an AI puppet its dialogue and to generate 3D props on demand, one hackathon app routes through a small WebSocket server that calls Claude Opus 4.7 via the Anthropic SDK. Speech is captured by the Web Speech API and spoken back by ElevenLabs, and browser speech synthesis serves as the fallback. Hand tracking is done by MediaPipe in WASM, while Three.js draws the 3D stage at 60 fps, all on a base of Bun, Vite and TypeScript. This is the stack of Virtual Puppet Theater, Rene Hangstrup Møller's prize-winning project from the Built with Opus 4.7 Claude Code hackathon.